Expedited notification of serious adverse events can have one of two scopes: every serious event, or only the ones thought to be related to the study intervention. According to the FDA clinical protocol template in Anthropic's clinical-trial-protocol skill, either version may be required of studies under independent oversight. The bodies it mentions are a safety monitoring committee, an independent safety monitor and a Data and Safety Monitoring Board (DSMB).